Short, confirmed-durable preferences, decisions, conventions and summaries are what the CoSens plugin for Claude saves to cosens through the tool `memory_write`. The skill that gives Claude this instruction is named remember. Authorized long files and documents take a different route in the plugin, through the document skill and `document_upload`.